Approval cards in Claude Desktop got new keyboard behavior in v18.19841.1 (2026-12-01). A shortcut such as Cmd+Enter on macOS, or Ctrl+Enter on Windows and Linux, usually stopped needing a second press. From an empty message box, that shortcut allowed the request and Esc denied it. Number keys answered a tool's approval card only while the card had keyboard focus.